**Q: If I disable web fetch or the shell through MDM, do conversations people already have open in Claude Desktop keep the tool?**

From Claude Desktop v2.37337.1 (2026-10-13), they did not. A `WebFetch` entry or a bare `Bash` entry added to the managed configuration key `disabledBuiltinTools` by device management began to also apply to open Cowork and Chat conversations. The change named those two entries specifically, and it concerned entries that device management added.

The same release added a spelling check: a tool name written with underscores or hyphens, such as `web_fetch` or `web-fetch`, raised a configuration warning. Write the names as `WebFetch` and `Bash`, and fix any entry that triggers the warning.